"I don't even know what headings this thing should have," says Daniel, a community garden organizer who is writing his first funding proposal.

Anthropic's doc-coauthoring skill anticipates that problem. It is a set of instructions for Claude, stored as a `SKILL.md` file in the anthropics/skills GitHub repository, that guides a user through writing a structured document. In Stage 2, Refinement & Structure, it says that when the user doesn't know what sections they need, Claude should suggest 3-5 sections appropriate to the document type, basing them on that type and on the template.

The suggestion isn't final. The skill tells Claude to ask whether the structure works or whether the user wants to adjust it. Daniel would see three to five proposed headings for his proposal and could accept or change them. The placeholder outline is created only once the structure is agreed.